**If I put a cache marker on one block of my Claude API request, is only that block cached? And what happens to the blocks below it?**

The marker, called a cache breakpoint, covers more than its own block. With prompt caching, Claude caches all the processing work up to and including the block that carries `cache_control` set to `{"type": "ephemeral"}`. Content after the breakpoint is processed normally, without caching.

Suppose a request has a long "Summarize this" block with the breakpoint, followed by a short "Focus on" block. The work for the "Summarize this" block is cached, and the work for the "Focus on" block is not. You can change that later block between requests and still reuse the cache, as long as everything through the breakpoint stays identical.